"Output safeguards" is a block that the `cold-start-interview` skill writes into the legal-clinic plugin's config (anthropics/claude-for-legal), for every skill in the plugin to apply. It has four elements: an AI-assisted label, confidence indicators that say explicitly where a skill is uncertain, verification prompts naming what the student should fact-check before relying on the output, and ethical reminders calibrated to the task. Its heading and closing line read:

```markdown
## Output safeguards (applied by every skill)

These are not optional and not configurable. They're the baseline.
```